The input parameters of a custom tool on a Managed Agents agent on Amazon Bedrock are described by a JSON Schema. When the agent is read with the public-beta Anthropic Terraform provider, that schema arrives as a String value rather than as nested attributes, and it is read-only. In the `anthropic_beta_bedrock_agent` data source, the attribute that carries it sits in the `tools.custom` nested schema and is named `input_schema`.

```text
tools.custom.input_schema
```